An hour into a planning meeting at a veterinary scheduling software company, nobody has agreed on how new tickets should reach the Claude classifier. One person wants the help desk to notify the code, another wants the code to check in periodically, and no one has looked at what the help desk offers.

That last point is where the decision starts. The choice between push-based and pull-based Claude ticket routing depends on what APIs the support ticketing system provides. Push-based routing relies on the ticket system sending a webhook event to your routing service, which classifies the intent and routes the ticket. Pull-based routing relies on your code pulling the latest tickets on a given schedule.

With the available APIs listed, the team can weigh the rest: push is more web-scalable but needs a public endpoint, while pull is easier to implement but sensitive to pull frequency.